**Can my own retrieval tool get citations as good as the ones Claude gives with web search?**

That was the goal of search result content blocks, which Anthropic launched in beta on July 3, 2025, for RAG (retrieval-augmented generation) applications. At launch, tools could return search results with proper source attribution, and Claude cited those sources in its responses automatically, matching the citation quality of web search. Custom knowledge base applications no longer needed document workarounds to get citations.

The beta was enabled with the header `search-results-2025-06-09`. That requirement was later dropped: the feature left beta on the Claude API and Vertex AI on August 8, 2025, and became available on Amazon Bedrock with no beta header on November 21, 2025.